**The organization-day benchmark for agent caching**

An organization-day is the unit in Anthropic's aggregate of first-party Claude API usage for the 14 days ending August 23, 2026. It counted as an agent loop when caching was used and the organization made at least 10 requests carrying tool definitions and tool results, averaging 9 or more prior tool calls per prompt. Across 303,003 organization-days from 106,487 organizations, prompt cache reads made up 84.2% of input tokens at the median and 91.7% at the upper quartile.